**Q: My personal Claude account was closed, and the export link they emailed me won't open. How do I request another one?**

You can't request another yourself. Repeating the export normally produces a new link, but that isn't possible when the link was sent because your personal Claude account closed. If it has expired or refuses to open, get in touch with Support soon. Timing matters, because after the account's data has been deleted, the export can't be sent again. In some cases an owner of your organization may need to contact Support on your behalf.